# Design note: a before-and-after view of agent file changes (Python Agent SDK)

**Goal.** Our review panel shows what Claude changed when it calls the `Write` and `NotebookEdit` tools through the Python Agent SDK.

**Write results.** The panel prefers `structuredPatch`, the list of diff hunks with `oldStart`, `oldLines`, `newStart`, `newLines` and `lines`. It never labels an empty list as "no change", because new files and diffs that Claude Code skipped give an empty list too. The fallback compares `originalFile` with the written content. That value can be `None`, either because the file is new or because the earlier content was too large to include.

The header line draws on `gitDiff` when the optional summary is present: `filename`, `status` (`"modified"` or `"added"`), and the counts `additions`, `deletions` and `changes`. Its `patch` string fills the raw view. `repository` gives the GitHub owner/repo when available, so the panel tolerates `None`.

```python
def write_header(output: dict) -> str:
    diff = output.get("gitDiff")
    if diff is None:
        return output["filePath"]
    return f'{diff["filename"]} {diff["status"]} +{diff["additions"]} -{diff["deletions"]}'
```

**NotebookEdit results.** This tool edits a Jupyter cell, given an absolute `notebook_path` and `new_source`, with optional `cell_id`, `cell_type` (`"code"` or `"markdown"`) and `edit_mode` (`"replace"`, `"insert"` or `"delete"`). The panel's cell view pairs `old_source`, present for replace and delete, with `new_source`. The notebook view compares `original_file` and `updated_file`. Labels come from `notebook_path`, `cell_type`, `language`, `edit_mode` and, when available, `cell_id`.

**Failures.** The `error` key in `NotebookEdit` output is an empty string, so the panel ignores it and checks `ToolResultBlock.is_error` on the tool result.